Headcount/compensation decomposition is the technique that the variance-analysis skill in Anthropic's finance plugin uses for payroll and people-cost variances. It splits the total compensation variance into five parts. Two have formulas, where HC means headcount:

```
1. Headcount variance    = (Actual HC - Budget HC) x Budget Avg Comp
2. Rate variance         = (Actual Avg Comp - Budget Avg Comp) x Budget HC
```

The other three are mix variance from shifts in level or department, timing variance from hiring earlier or later than planned, and attrition impact, which is the savings from unplanned departures, partially offset by backfill costs.